**A finished one-time task is missing from the Code tab**

After a one-time scheduled task finishes in the Code tab of Claude Desktop on third-party (3P), a user looking for it on the **Scheduled** page won't find it in the list at first. The page omits finished one-time tasks unless the user asks for them. To bring the task into view, the user opens the sort menu on that page and picks **Include completed**.